# How to check an agent loop's prompt cache health against production figures

An agent loop on the Claude API is a series of requests that carry tool definitions and accumulating tool results. Its cache-read share is the fraction of all input tokens that prompt caching served from the cache.

1. **Compute your share.** Using the `usage` fields of the responses, add up the tokens read from the cache over a day and divide by all input tokens: read, written and uncached.

2. **Place it in the distribution.** Anthropic aggregated first-party API usage by agent loops that used caching, over the 14 days ending August 23, 2026. The unit is an organization-day, meaning one organization's usage on one day. The median share was 84.2%, and the upper quartile was 91.7%. The best tenth reached at least 95.9% for coding agents, and 94.2% to 94.8% for support, research, data and other agents.

3. **For a coding agent, apply the coding figures.** Roughly 72% of coding organization-days had a share of 80% or higher. Deep in a loop, at 25 or more earlier tool calls, a six-hour sample of coding requests showed 92% of input read, 7% written and less than 1% uncached.

4. **Investigate large writes.** One known trigger is moving a 5-minute conversation to the 1-hour duration. On Claude Fable 5.1, Claude Opus 5.5, Claude Sonnet 5.5 and Claude Haiku 5.5, the first such request with a new turn rewrote the whole prompt at the 1-hour price, and reads resumed on the request after it.

5. **Estimate the money involved.** Recalculate your bill with all input at the input price. For 40-request Claude Sonnet 5.5 triage sessions (5-minute cache, no pauses), that method gave $3.70 USD against $0.51 USD with caching, an 86% saving or a factor of 7.3. The figure depends on the read price: at the launch price of $0.20 USD per million tokens, it is 82%.